Machines beyond your offices and data centers may also need to be allowed. An inventory of networks for IP allowlisting (beta), which restricts covered requests in Claude Platform and Claude Enterprise organizations, has to record public addresses in both IPv4 and IPv6. The check that runs on save examines only your own current address, so it won't notice an omitted machine. For any organization that runs self-hosted sandboxes, the inventory must include the sandbox workers.